**Is a Claude Code plugin marketplace some kind of app store that Anthropic hosts?**

No. A Claude Code plugin marketplace is a catalog, not a hosted store. Concretely, it is a repository or a directory that contains a file at `.claude-plugin/marketplace.json`. That file lists plugins and says where to fetch each one.

A plugin, in turn, is a directory of skills, agents, hooks, MCP servers, or other components that Claude Code installs and loads as one unit. The marketplace's job is to tell Claude Code which plugins are on offer and where to get them. Anthropic has an official marketplace of this kind, and a coworker or an organization can publish one too.